**Our log of Claude's between-tool commentary went quiet after a model switch. What changed?**

*We collect `text` blocks on the Claude API, and we just moved to `claude-fable-5-2`.*

Claude Fable 5.2 writes those short notes between tool calls, called progress updates (a beta feature), as `thinking` blocks, so a collector that reads only `text` blocks misses them. Nine models work this way:

| Model | ID |
|---|---|
| Claude Fable 5.2 | `claude-fable-5-2` |
| Claude Mythos 5.2 | `claude-mythos-5-2` |
| Claude Fable 5.1 | `claude-fable-5-1` |
| Claude Mythos 5.1 | `claude-mythos-5-1` |
| Claude Fable 5 | `claude-fable-5` |
| Claude Opus 5.6 | `claude-opus-5-6` |
| Claude Opus 5.5 | `claude-opus-5-5` |
| Claude Sonnet 5.6 | `claude-sonnet-5-6` |
| Claude Sonnet 5.5 | `claude-sonnet-5-5` |

Any other model puts such notes in `text` blocks. On Opus 5.6, Sonnet 5.6 and Sonnet 5.5, shorter remarks still arrive as `text`.